**Troubleshooting: cache writes on every request, shared prefix never fully read**

*Symptom.* An application sends a large fixed preamble to the Claude API, followed by freshly retrieved database rows and a one-off question. Automatic prompt caching is enabled. In the response `usage` object, `cache_creation_input_tokens` (tokens written to the cache) shows up on every request, while `cache_read_input_tokens` (tokens served from the cache) never grows to cover the full shared preamble.

*Cause.* Automatic caching is requested through a `cache_control` field on the request itself rather than on a content block. The system chooses the breakpoint, meaning the end of the cached prefix, by taking the last cacheable block. That suits a growing conversation, where the breakpoint advances turn by turn. Here the last block holds rows and a question that will never recur, so the breakpoint falls after unique content. Each call pays the write premium on bytes that are never read back, which is purely a surcharge.

*Fix.* Replace the request-level field with an explicit marker on the block that ends the shared portion. If the preamble lives in the system prompt, mark its last block:

```json
"system": [
  {"type": "text", "text": "<shared preamble>", "cache_control": {"type": "ephemeral"}}
]
```

The rows and the question then follow the breakpoint, and the preamble becomes the reusable entry.

*Related check.* Automatic placement gives no warning when it adjusts. If the request's final block cannot serve as a cache target, the breakpoint moves back to the closest eligible block, and when none exists, nothing is cached. The `usage` fields are the way to confirm what actually happened.